**Vulnerabilities that existing scanners missed**

Vulnerabilities overlooked by the scanners already in place were found, validated, and fixed when two security teams applied Claude Mythos-class models to their own codebases, Anthropic reported on October 6, 2026. Finding exploit chains was part of that effort. The teams worked with the models through Project Glasswing, and by Anthropic's account they were the security teams at Comcast and at Booz Allen.